Proof that memories outlive the container that wrote them comes from a second Managed Agents session. Once the first container has exited, a new session is asked what it remembers, and its answer is read with `ant beta:sessions:events list --session-id ...`. For a view from the server, `ant beta:memory-stores:memories list --memory-store-id "$store" --view full` lists the memories, where `$store` is the memory store ID taken from `claude-lock.json`. This is the persistence check for the `docker-memory/` demo in anthropics/claude-quickstarts.